Your organization's admin default has Remote Control auto-connect on, yet your Claude Code sessions start unconnected. One cause is a variable on your side: defaults, whether the admin's or Claude Code's own, don't auto-connect sessions when only `DISABLE_TELEMETRY` or `DO_NOT_TRACK` is set. The fix is an explicit choice, turning on **Enable Remote Control for all sessions** in `/config`. It applies provided your Claude Code version satisfies the requirement for those variables and Trusted Devices isn't required by your organization. Other blockers, like an LLM gateway or `CLAUDE_CODE_DISABLE_FEATURE_FLAGS`, fall under Remote Control's general requirements.